**Review questions on the Anthropic C# SDK, versions 12.36.0 to 12.44.0**

**What happens when `client.Beta.Skills.Delete()` is called on a Skill that still has versions?**
The answer depends on the SDK version. Before 12.44.0 (2026-08-27), the call was refused as long as any version existed. That release changed the beta method so that the Skill and every one of its versions are deleted together, and the result type became `BetaDeletedSkill` in place of `SkillDeleteResponse`.

**Can a dream update its input memory store instead of producing another one?**
Yes, from 12.41.0 (2026-08-19), which added `output_behavior` to dream creation. The two choices are to create a new memory store or to update the input store in place. Dreaming itself had been supported since 12.36.0 (2026-07-16), so a project on 12.36.0 through 12.40.0 has dreaming without that setting.

**What else did 12.36.0 contain?**
Besides dreaming, the release added support for MCP Tunnels, where MCP is the Model Context Protocol. It also added a helper, the session delta accumulator, for `agent.message` previews.

**Code written against 12.37.0 branches on stop reasons. Which value is it likely to lack?**
It predates `model_context_window_exceeded`, the stop reason that version 12.38.0 added on 2026-07-23.

**Which of these changes altered existing behavior rather than adding something?**
Only the 12.44.0 change to `Delete()` did. Dreaming, `output_behavior`, MCP Tunnels, the accumulator and the new stop reason were all reported as additions.